**Q: Haiku 5.5 vs Mythos 5. How big is the price gap, and what else is different on paper?**

Claude Haiku 5.5 starts from $0.10 per million input tokens and $0.50 per million output tokens. Claude Mythos 5 charges $10 and $50, which is 100 times Haiku's starting rates. Note that Haiku's figures are "from" prices.

Context window (1M tokens) and max output (128K tokens) are equal on the two models. Haiku 5.5 has adaptive thinking with a default effort of `medium` on the Claude API, while Mythos 5 has adaptive thinking that is always on and defaults to `high`. The reliable knowledge cutoff is June 2026 for Haiku 5.5 and January 2026 for Mythos 5, which is also limited to verified organizations.